**Our Python wrapper has a "no thinking" switch that sends `thinking={"type": "disabled"}`. What should it do when the model is Claude Opus 5.6?**

Map it to low effort, because thinking can't be disabled on Claude Opus 5.6. That value, which code for a model such as Claude Opus 5 might send, returns a 400 error:

```text
"thinking.type.disabled" is not supported for this model. Use "thinking.type.adaptive" and to minimize thinking, set "output_config.effort" to "low".
```

Drop `thinking` or change its type to `"adaptive"`. If callers use the switch to save tokens, have it lower the effort level:

```python
client.messages.create(
    model="claude-opus-5-6",
    max_tokens=16000,
    output_config={"effort": "low"},
    messages=[{"role": "user", "content": "..."}],
)
```

Consider renaming the switch, since `low` minimizes thinking but leaves it on.